When should an app give up on server-held conversation for good? An astronomy club's observing planner keeps trying it for one member's chat, failing, and trying again every turn.

The planner sends `thread` from its own Python code, using message threads (Messages API beta `message-threads-2026-08-12`) with `claude-opus-5-6`. A per-conversation flag, `threaded`, starts as `True` and becomes `False` in two cases:

- A create or continue request returns `thread_unsupported_request`.
- A continue request returns `thread_not_found` directly after a replay, that is, after the full conversation was just re-sent in a new thread.

```python
if code == "thread_unsupported_request" or (code == "thread_not_found" and replayed):
    threaded = False
```

That condition handles the continue request; the create request checks `thread_unsupported_request` alone. The flag is never reset. The member still gets an answer, because the failed turn is re-sent at once without `thread`, and every later turn of that conversation goes without it too.